Attorneys at a music-licensing marketplace wrote model summaries for a set of royalty agreements. Their complaint about the Claude Opus 5.6 summaries, generated through the Claude API, is that a payment term or a territory clause sometimes seems absent. The developer currently checks by highlighting matching passages in two browser tabs.

ROUGE scores put a number on that comparison. The metric measures how much a generated summary overlaps with a reference summary created by an expert, which here means the attorneys' versions. ROUGE focuses primarily on recall, so it is useful for evaluating content coverage, and coverage is exactly the attorneys' worry.

The developer can score each Claude summary against its attorney-written reference and include ROUGE as one metric in an empirical evaluation, next to options such as BLEU, embedding similarity, LLM-based grading and human review.